**Q: Before I remove a Slack channel from Claude Tag, what exactly gets deleted, and can I get any of it back?**

Remove Slack Channel in Anthropic's beta API deletes data in two stages, and none of it can be restored.

```
DELETE /v1/organizations/claude_tag/slack_channels/{id}
```

The channel's stored settings and its Bundle Targets are deleted at once. Then, in the background, the removal deletes the channel's sessions and their transcripts, its memory, its routines and the artifacts published from it. What the request does not touch is Slack itself: the channel in Slack and the messages in it are unchanged.